Check-ins in the single-agent-loop skill (Anthropic's anthropics/single-agent-loop-kit) are stops where Claude recommends and the person decides. There are four every time: after the audit, before a paid run that no earlier check-in covered, after the baseline, and after each change once it is compared. A change means one row of the worklist, so there is one check-in per change and not one per edit inside it. The skill's reason is that the person knows things the code does not: who owns an agent, which failures hurt, and what is about to change.